**No attorney here to confirm a filing with. Does the ip-legal plugin say where to find one?**

It does. The portfolio skill in the ip-legal plugin of Anthropic's claude-for-legal repository includes a pointer in the gate message that `/ip-legal:portfolio --update` shows to non-lawyers. For anyone who needs a licensed attorney, solicitor, barrister or other authorised legal professional, it calls the professional regulator's referral service the fastest starting point. The bodies it names are:

- US: the state bar
- England & Wales: the SRA or Bar Standards Board
- Scotland, Northern Ireland, Ireland, Canada or Australia: the Law Society
- Elsewhere: your jurisdiction's equivalent